# Worked Example: Two Dreams, One Memory Store

This example follows two requests to the Claude API's beta Dreams feature, where a dream is an asynchronous job that uses past sessions to produce a reorganized version of a memory store.

A developer starts dream A by sending `POST /v1/dreams`. Its inputs, the sources it reads, are a memory store (`BetaDreamMemoryStoreInput`) and a set of sessions (`BetaDreamSessionsInput`), the two kinds that `BetaDreamInput` allows. The API returns the dream, which the developer polls for the result.

While dream A is `running`, the developer sends a second create request. It sets `output_behavior`, the option that chooses the store a dream writes to, to `update_existing`, and its target is the store that dream A is writing into. The API answers with status 409 and a `BetaTargetStoreHeldErrorObject`, whose `type` is `"conflict_error"`. The `x-should-retry` header is `false`, and `message` names dream A's ID if the server can identify it.

Dream A has not reached a final status, so the developer can either wait for it to end or cancel it before trying again. The developer waits until it shows `completed` and retries at once, but a second 409 comes back. This can happen because a dream that has just stopped may still be finishing its last writes. With the other dream already `completed` (the same holds for `failed` or `canceled`), the remedy is to retry after a short wait.